Anthropic's guide "The AI Investment Firm" lays out the steps Claude follows when quant researchers explore signals with Claude Code. A session starts with a check of the new dataset for gaps, survivorship, and point-in-time integrity. Claude then explores feature-engineering ideas, codes the signal, writes the data-quality checks, and runs the backtest on historical data. It reports Sharpe, drawdown, and turnover in the tear sheet, the summary of the backtest's results.